A veterinary clinic chain mirrors every container it runs into a private registry. Its developer fills in a row for each image and gets stuck on the old Claude tunnel install: there is a proxy image, but no client image turns up, and she suspects a failed copy.

The copy is complete. Chart 2 of the MCP tunnels research preview has no tunnel client image, so its absence is expected.

The list grows when the clinic moves to the current release of MCP tunnels in Claude Enterprise, which has two images: `tunnel-client` and `tunnel-gateway`, the proxy. Anthropic's release workflow signs both images and the Helm chart. Helm, Argo CD, and Docker don't check those signatures, so she verifies them before each install or upgrade. She takes the digests from the MCP tunnel releases page rather than the registry, because older signed releases also pass the signature check.